Every night, Obinna's script has an agent scan a repository for outdated packages and then feeds the findings into a spreadsheet. He ends his prompt with a plea to answer in JSON and pulls the fields out with regular expressions, which break whenever the wording shifts.

The TypeScript Agent SDK offers structured outputs for this. The `query()` option `outputFormat` defines the output format for agent results and has the shape `{ type: 'json_schema', schema: JSONSchema }`. It is `undefined` by default. Obinna describes the fields he needs as a JSON Schema:

```typescript
import { query } from "@anthropic-ai/claude-agent-sdk";

for await (const message of query({
  prompt: "List the outdated packages",
  options: {
    outputFormat: {
      type: "json_schema",
      schema: {
        type: "object",
        properties: { packages: { type: "array", items: { type: "string" } } },
        required: ["packages"],
      },
    },
  },
})) {
  console.log(message);
}
```

The outer `type` is the literal string `'json_schema'`, and his own schema goes under the `schema` key.